Reading a single built-in rule of Claude Code's auto mode classifier in full doesn't require `jq`. Supply the first part of the rule's label, in any letter case, and the rules whose labels begin with that text are printed, while sections that contain no match come back as empty lists. The flag that does this is `--label` on the `defaults` subcommand:

```bash
claude auto-mode defaults --label 'Git Destructive'
```